**New to this. When I add a `wag` credential, how do I write more than one permission, and what happens if I skip `scope`? We use Keycloak, if that matters.**

In self-hosted Claude Managed Agents, a `wag` credential is the vault entry used for workload authorization grants (beta), which get an agent an OAuth access token for an MCP server. Its `scope` is a space-separated list, so multiple scopes go in one value with spaces between them. A single scope looks like `"scope": "tickets:read"`.

If you omit `scope`, the authorization server's own rules decide what access the agent gets. Your choice of server does matter here: with Keycloak, always set `scope`.